**Recipe: backfilling several days from the Claude Code Analytics API in bash**

The Claude Code Analytics API, part of the Admin API, returns metrics for one day per request, the day given in `starting_at`. A backfill is therefore a series of requests.

**Step 1. Confirm that one day works.** The smallest call needs a date and two headers, with an Admin API key in `ANTHROPIC_ADMIN_KEY`:

```bash
curl "https://api.anthropic.com/v1/organizations/usage_report/claude_code?starting_at=2025-09-08" \
  -H "anthropic-version: 2026-10-21" \
  -H "x-api-key: $ANTHROPIC_ADMIN_KEY"
```

**Step 2. Repeat for each date.** Because this is becoming an integration, add a `User-Agent` header. It is recommended, and it helps Anthropic understand usage patterns.

```bash
for day in 2025-09-08 2025-09-09 2025-09-10; do
  curl "https://api.anthropic.com/v1/organizations/usage_report/claude_code?starting_at=$day&limit=20" \
    -H "anthropic-version: 2026-10-21" \
    -H "x-api-key: $ANTHROPIC_ADMIN_KEY" \
    -H "User-Agent: YourApp/1.0.0 (https://example.com)"
done
```

**Step 3. Fetch the remaining pages of each day.** The loop above retrieves only the first page. Take the opaque cursor from the response's `next_page` field and send it as `page`, keeping `starting_at` unchanged:

```bash
curl "https://api.anthropic.com/v1/organizations/usage_report/claude_code?starting_at=2025-09-08&page=page_MjAyNS0wNS0xNFQwMDowMDowMFo=" \
  -H "anthropic-version: 2026-10-21" \
  -H "x-api-key: $ANTHROPIC_ADMIN_KEY"
```

Pass the cursor back exactly as received. This cursor-based pagination is stable, which suits large result sets.

**Step 4. Treat the newest data with care.** For consistency, metrics arrive up to 1 hour late. A request covering activity from the past hour may not include it yet, so schedule the fetch after that delay has passed.